Seven stages carry a Zoom Phone integration from account setup to security. Work begins with the prerequisites of a Zoom Phone license, admin setup and SMS readiness, followed by an OAuth app with scopes in Marketplace and a choice of integration surface. The integration then captures real-time Smart Embed events and/or webhooks, stores call identifiers to correlate records, maps data in a migration-safe way, and finally hardens security. The Zoom plugin in Anthropic's knowledge-work-plugins repository calls this the common lifecycle pattern in its `build-zoom-phone-integration` skill.